A freelance journalist on a tight budget wanted Hyperliquid trader data in Claude for a single article. She needed to know whether she had to pay or register before she could start asking questions.

The Claude marketplace listing for Coinversa Pulse, the plugin she had in mind, spells out the requirement. A Coinversa account is needed, and that account is free. The sign-in happens at the moment of connecting the plugin. New accounts also receive a 14-day Pro trial. So her steps were to choose "Add to Claude" on the Coinversa Pulse listing, sign in to her free Coinversa account when connecting, and, as a new account holder, use the two-week Pro trial while she researched the piece.